**Q: We use `blockReadsOutsideWorkingDirectories` with the TypeScript Agent SDK. To let Claude read one shared folder, I have to make it a working directory, right?**

Not since version 0.3.316. That release of the Claude Agent SDK for TypeScript added `permissions.blockReadsExemptPaths` to the `Settings` type. It holds paths that `blockReadsOutsideWorkingDirectories` lets through without making them working directories, so your shared folder can be exempted from the read block while staying outside the working set.

Where you put the setting matters. `permissions.blockReadsExemptPaths` is read only from `--settings` and from settings that the host sends. A value placed in any other settings source is not read, so supply it from your host application or through the `--settings` flag.